The missing tool definition error is a 400 `invalid_request_error` from the Claude API, with a message like "Tool reference 'unknown_tool' not found in available tools". It means a `tool_reference` block, the pointer that tool search uses for a discovered tool, names something absent from the request's `tools` array. To resolve it, supply a complete definition for every tool that could be discovered:

```json
{
  "name": "my_tool",
  "description": "Full description here",
  "input_schema": {
    "type": "object"
  },
  "defer_loading": true
}
```